**What import path and constructor does the Anthropic Go SDK use for Claude Platform on AWS?**

Fetch the v2 Go SDK module, then import its `aws` package. Claude Platform on AWS is the Anthropic-operated way to reach Claude with AWS IAM access control and AWS Marketplace billing.

```bash
go get github.com/anthropics/anthropic-sdk-go/v2
```

```go
import anthropicaws "github.com/anthropics/anthropic-sdk-go/v2/aws"
```

Construct the client by passing a context and a config:

```go
anthropicaws.NewClient(ctx, anthropicaws.ClientConfig{})
```

The import path is the module path with `/aws` appended, and `anthropicaws` is the import alias. With an empty `ClientConfig{}`, two required values have to come from the environment: `AWS_REGION` for the region and `ANTHROPIC_AWS_WORKSPACE_ID` for your Claude workspace. Neither has a fallback. Requests use bare model IDs such as `claude-sonnet-5-6`.